**I'm new to the Zoom Video SDK for Web. How does my app find out that a participant needs to agree to being recorded, and how do I send their answer back?**

When individual recording is enabled, participants must consent, and your app handles that by listening to the `individual-recording-change` event. The React example in the Zoom plugin's recording guide opens a consent dialog when the event's `payload.state` is `'Ask'`. Its Accept button awaits `recordingClient.acceptIndividualRecording()`, and its Decline button awaits `recordingClient.declineIndividualRecording()`. Either way, the dialog is hidden afterwards. Here `recordingClient` is the object returned by `client.getRecordingClient()`, and `setShowConsent` controls whether the dialog is visible:

```typescript
const acceptConsent = async () => {
  await recordingClient.acceptIndividualRecording();
  setShowConsent(false);
};

const declineConsent = async () => {
  await recordingClient.declineIndividualRecording();
  setShowConsent(false);
};
```